**`capability_access_all_ga`**

`capability_access_all_ga` is one of two blanket capability-access modes that an RBAC (role-based access control) Role can hold on an `organization` resource. The other mode, `capability_access_all`, grants every product-feature entitlement except `inference_hooks_inspection`. `capability_access_all_ga` grants the subset of those entitlements that are for stable features, as that subset stands at permission-check time. Neither mode grants model-access entitlements. The value appears as an `action` in the Claude API's List RBAC Role Permissions response, which is available to Claude Enterprise organizations only.